# How to diagnose missing GitHub access in a Claude Tag channel

Use this procedure when Claude, mentioned in a Slack channel through Claude Tag, says it has no GitHub access or can't find a repository. There are three causes: the repository isn't granted to the channel, the thread is stale, or the GitHub App installation doesn't cover the repository. Work through them in that order, even if GitHub used to work in this channel and then stopped.

1. **Confirm the grant.** At `claude.ai/admin-settings/claude-tag`, open the **Channels** tab under **Claude's access** and select the channel. The repository should appear in its **Claude's access** table. It counts whether it was added on the channel's own page, is inherited from the workspace or the **Slack** page, or is held by a bundle (a group of access items) that applies to the channel.
2. **Test in a fresh thread.** A new thread picks up every configuration change, so do this before looking any further. Ask Claude to read a file from the repository. With the grant in place, the request works in the new thread.
3. **Check the installation.** If Claude says the repository isn't available, isn't configured, or returned a 403, look at the GitHub App. Its repository selection sits upstream of the grant in Claude. Open `claude.ai/admin-settings/source-control` and find the organization that owns the repository in the **GitHub** section. Its status should be **Connected**.

**Exception for GitHub Enterprise Server (GHE):** the github.com App install doesn't cover GHE repositories. For those, confirm that the GHE host is registered in place of the installation check.